Marisol translates cookbooks as a freelancer. Over several weeks she has asked Claude about regional ingredient names in a dozen separate conversations, and she now wants those conversations to sit inside the private project she keeps for one book. She wonders whether a conversation that already exists can be relocated there.

Anthropic's Claude changelog answered this on Dec 14, 2026, in an entry titled "Move chats into projects." The entry reads: "You can now move your own chats into your private projects, in beta on Pro, Max, and Ultra plans."

Three conditions apply to Marisol's case. The chats must be her own, the destination must be one of her private projects, and her plan must be Pro, Max, or Ultra. If all three hold, she can move the ingredient chats into the book's project. The capability was announced as a beta.